**Tool names in the Webflow plugin for Claude**

The Webflow plugin for Claude lists 24 tools on the Claude marketplace. Most of them begin with the prefix `data_`, as in `data_cms_tool` and `data_pages_tool`. Three tools lack that prefix:

```
ask_webflow_ai
asset_tool
designer_tool
```

The tool `asset_tool` is listed separately from the similarly named `data_assets_tool`, which does carry the prefix.